A game studio runs separate Claude workspaces for dialogue generation, player support and internal tools. After someone edits access to the studio's own encryption key, the developers need to know which of these still work. Their spreadsheet of workspaces is out of date.

The `external_key` events from organization webhooks (beta, Claude API) name only the customer-managed encryption key, and key validation tests one workspace at most. The studio checks the workspaces directly in three steps:

1. List the organization's workspaces through the Admin API with `include_default=true`.
2. Keep those whose `external_key_id` holds the key's ID, the `ekey_` value in the event's `data.id`.
3. Send a Messages API request in each of them, using an API key that can act in that workspace.

A `cmek_key_disabled`, `cmek_key_network_blocked` or `cmek_key_unreachable` error marks a workspace with a key problem. A success means the key works or stopped working less than an hour ago.